**I figured every worker calls the model, so I was about to copy our Amazon Bedrock credentials onto all of them. Correct for self-hosted Claude Managed Agents?**

No, leave them off. In self-hosted Claude Managed Agents, model calls come from the server (`cma-server`), which runs the agent loop and contacts your inference provider whenever the agent needs the model. The credential for those calls is the inference credential, and the server holds it. Workers take work from the server and run the agent's shell and file tools in your sandboxes, so they have no need for it; they hold an environment key instead. Your applications don't need the inference credential either, since they authenticate to your server with the server API key.